Each setting in a site reliability engineer's proxy looks harmless by itself, but he worries that two of them together might disable a protection with no warning. The attack surface analysis in the Claude Security plugin for Claude Code has a stage for this, the configuration interaction audit, which is the third and last in its order. It looks for combinations of options that silently switch off a security feature.

The stage produces findings with the exact options and values involved, so he can see precisely which combination causes the problem. It also produces proposed fixes as patch files. Those patches are untested and are applied only when he chooses, so he should read each one first. If this is his only concern, he can ask for the configuration interaction audit alone.